# Outside content in Claude Sonnet 5.5 tasks: seeking it and distrusting it

Products built on Claude Sonnet 5.5 often want the model to read more outside material. For a report or a comparison, a system prompt can direct it to gather current sources instead of writing from training knowledge. Where a search tool exists, the prompt can also require checks on specifics that may have changed since training, such as what is allowed, required, or charged, "even when you feel confident."

Content read during a task is also the route for indirect prompt injection, in which malicious instructions arrive through tool results or similar material. Claude Sonnet 5.5 is trained to resist such instructions. The same caution occasionally misfires on a message that the user really wrote.

Position explains much of the misfire. Picture a user who types "only compare the annual plans" while searches are running. If the application's harness, the code that runs the tool loop, inserts those words in a `tool_result` block, it has chosen the placement the model misreads most often, and user text should never go there. A mid-conversation system message set directly after a tool result carries the risk as well. In both cases Claude Sonnet 5.5 may report that the tool result held text posing as a message from the user, then disregard it or request confirmation. The words belong in the user message, as a text block after the last `tool_result`.

Frequency matters too. Allowing messages partway through a multistep turn places text right after tool results, and a harness that adds instructions or context on each step can do so on every tool call. A one-turn reminder sent occasionally arrives far less often. When even that reminder draws suspicion from Claude Sonnet 5.5, the remedy is to send it less frequently.